When a traveler leaves the support chat in an airline's iPhone app, the native side needs to hear about it. Mei, who maintains the app, wants to know exactly what message arrives and on which channel.

In the Zoom plugin's iOS JS bridge pattern for the virtual agent, found in Anthropic's knowledge-work-plugins repository, that job belongs to the `exitHandler`, one of two handlers set on `window.zoomCampaignSdk.native` after the `zoomCampaignSdk:ready` event. Its `handle` function takes no argument and posts a fixed string:

```js
exitHandler: { handle: function() { window.webkit.messageHandlers.zoomLiveSDKMessageHandler.postMessage('close_web_vc'); } }
```

The channel is the message handler named `zoomLiveSDKMessageHandler`, and the payload is the plain string `'close_web_vc'`, not JSON. Mei's Swift code therefore listens on that handler name and compares the incoming message with `close_web_vc`.